# Questions about repetition in the canvas-design skill

The canvas-design skill in Anthropic's anthropics/skills repository has Claude write a design philosophy, an aesthetic movement described in prose, and then turn it into visual art. Two of its guidelines concern repetition and point in opposite directions.

**What should not be repeated?**
Design aspects. The "Avoid redundancy" guideline says each one is mentioned once. Points on color theory, spatial relationships or typographic principles may come back only when they add new depth.

**What must be repeated?**
Craftsmanship. The philosophy has to stress multiple times that the final work should seem to have taken countless hours, to have been labored over with care, and to come from someone at the top of their field. The skill calls this framing essential and suggests wording such as "painstaking attention," "master-level execution," "meticulously crafted" and "the product of deep expertise."

**Do the skill's own examples use this language?**
They do. "Concrete Poetry" is about communicating through monumental form and bold geometry, with massive color blocks, sculptural typography and Brutalist spatial divisions, described as Polish poster energy meeting Le Corbusier. It ends with "Every element placed with the precision of a master craftsman." "Chromatic Language" makes color the primary information system, pairs Josef Albers' interaction with data visualization, and uses small sans-serif labels. Its last line is "The result of painstaking chromatic calibration."

**Are those examples full-length models?**
No. The two belong to a set of five that also includes "Analog Meditation", "Organic Systems" and "Geometric Silence", and the skill labels all of them condensed. An actual philosophy should be 4-6 substantial paragraphs.